Reviewing engagement, checking progress and keeping customer-facing workflows moving from a single place depend on Claude having information about the digital sales rooms and onboarding spaces involved. "Claude gets full context on your spaces" is how one Claude marketplace listing puts it. The claim comes from the listing for the Valuecase App, which connects Claude to a Valuecase workspace through Valuecase MCP.